A help desk technician sees a split in her tickets. Most employees' online lookups in the Claude tab of Claude Desktop on third-party (3P) run straight through, but people on laptops that haven't been updated must approve every single one. All devices share one `websearch` entry in `managedMcpServers`, which configures the built-in web search, and the entry has no `toolPolicy`.

The app version explains the difference. Before Claude Desktop 19.9903.0, users were prompted to approve each built-in web search unless the entry's `toolPolicy` set `web_search` to `"allow"`. From that version on, searches in the Claude tab run without a prompt by default.

To stop the prompts on the older laptops, the administrator adds this line to the `websearch` entry:

```json
"toolPolicy": { "web_search": "allow" }
```